A backend developer is writing a helper that assembles CRM queries from separate pieces, and he needs to know the sequence in which the pieces go. The Salesforce REST API reference in the salesforce plugin of Anthropic's claude-tag-plugins repository lays out the clause order for SOQL, Salesforce's query language. `SELECT` and `FROM` come first, and the clauses in square brackets are optional:

```
SELECT fieldList [, (childSubquery)]
FROM objectType
[USING SCOPE filterScope]
[WHERE conditions]
[WITH SECURITY_ENFORCED]
[GROUP BY fieldGroupBy [HAVING condition]]
[ORDER BY fieldOrderBy [ASC|DESC] [NULLS {FIRST|LAST}]]
[LIMIT n]
[OFFSET n]
[FOR {VIEW | REFERENCE | UPDATE}]
```

He had planned to walk through large result sets by skipping rows. `OFFSET` has a maximum of 2000, and the reference warns against using it for deep paging.